Editing or publishing tinydot content with Claude can involve pages, markdown, wikilinks, embeds, frontmatter, whole sites or their customization. The Tinydot plugin in the Claude marketplace has a skill covering that range of work, and it activates for any tinydot content editing or publishing task. That skill is `tinydot-content`.